The Mythos models, Claude Mythos 5.1 and Claude Mythos 5.2, have limited platform reach for compaction and preserved thinking, the Messages API beta in which thinking stays valid in turns kept after an API-written summary. They are supported on three platforms: the Claude API, Claude Models on Google Cloud (Google managed) and Microsoft Foundry (hosted on Anthropic). They are not supported for it on Microsoft Foundry (hosted on Azure), Claude Platform on AWS or Amazon Bedrock.